**My Admin API key reads the Compliance API Activity Feed without trouble, so it can also delete the chats I find there, right?**

No, that step needs a different key type. The Activity Feed lives at `GET /v1/compliance/activities`, and both Compliance Access Keys (`sk-ant-api01-...`) and Admin API keys (`sk-ant-admin01-...`) can call it when they carry the `read:compliance_activities` scope. The feed tells you that something happened, for example a `claude_chat_created` entry with its `claude_chat_id`. Querying or deleting the underlying chats, files, and projects behind those activities requires a Compliance Access Key. Plan to provision one if your integration goes beyond reading activity records and works with the content itself.